# Troubleshooting: missing features in Claude Code and Cowork after the HIPAA configuration is applied

These entries apply to a HIPAA-ready Claude Enterprise plan with the HIPAA configuration applied to Claude Code (local mode) and Claude Cowork (local mode). "BAA" means Anthropic's Business Associate Agreement. The Skills setting is in Organization settings > Plugins & skills, in the "Policy" tab.

**A skill on my computer works in the terminal but not in Cowork.**
The surfaces have different defaults. Skills and plugins stored on a member's computer are available in the terminal and in the Code tab of Claude Desktop unless managed settings turn them off. Cowork keeps them off until an Owner enables Skills. The BAA doesn't cover them on any of these surfaces.

**Skills is on, but I still can't create a skill.**
An Owner must also turn on User-created skills in the "Policy" tab. Skill creation in Claude and Cowork requires both settings and remains uncovered by the BAA.

**I can't record a skill in Cowork.**
Record a skill, where Claude watches the screen, is not available under the configuration.

**Claude doesn't suggest skills, plugins or connectors.**
Suggestions of skills and plugins are off until an Owner turns on Skills, and the BAA doesn't cover them afterward. Suggestions of connectors to add are not available, so an Owner has nothing to switch on.

**Claude in Chrome is off.**
An Owner can enable it in Organization settings > Claude in Chrome. Enabling it does not bring it under the BAA.